A freelance data analyst wants a desk counter that shows how much Claude has written today and that keeps its number when she restarts the app at lunch. The heartbeat snapshot of the Hardware Buddy BLE Protocol, the status object that the Claude desktop apps send to a device over Bluetooth LE, includes two counters, shown here in an excerpt:

```json
{
  "tokens": 184502,
  "tokens_today": 31200
}
```

`tokens` is the cumulative count of output tokens since the desktop app started, so it is tied to the app's launch and not to the calendar. `tokens_today` counts output tokens since local midnight. It is persisted, so it survives a restart, and it resets at local midnight. Her daily counter should display `tokens_today`. Both fields count output tokens.